**Seeing which skills and plugins a Claude organization uses**

How many people used a given plugin over the last 30 days? Which version is it on, where did it come from, what are its capabilities, and who is its audience? Admins of a Claude Team or Enterprise organization get these answers for skills and plugins together in one table, which also covers items that users created. For those user-made items, an admin sees metadata and sharing status only, and the files stay out of view. The table is the "Inventory" tab under Organization settings > Plugins & skills.